**New to workflows in Claude Code. Where do I control one after it starts, and why is a run I stopped still showing below the input box?**

There are two places to manage a dynamic workflow run, which is a script orchestrating subagents in the background. You can open the `/workflows` view, or expand the run's progress line in the task panel beneath the input box.

A stopped run remains listed in that task panel for as long as any of its agents' processes are still running, so what you're seeing means at least one process hasn't exited. Stopping the run a second time makes Claude Code signal those processes again.